`docker-compose.yaml` in the MCP tunnels quickstart for Claude Platform (research preview) declares `mcp-proxy`, `cloudflared` and `hello-mcp`. The first two make up the two-container tunnel stack, and the third is the sample MCP server that runs alongside it. Each service carries the same restart policy, as this excerpt shows with the other settings left out:

```yaml
services:
  mcp-proxy:
    restart: unless-stopped

  cloudflared:
    restart: unless-stopped

  hello-mcp:
    restart: unless-stopped
```